**Design note: a two-stage catalog pipeline on the Message Batches API (Java)**

**Goal.** Generate descriptions for 180,000 catalog items with Claude. Nobody reads the text as it is produced, so the work goes to the Message Batches API (`POST /v1/messages/batches`), which handles Messages API requests asynchronously and charges half the standard price.

**Splitting the input.** A batch is capped at 100,000 requests or 256 MB. The 180,000 items therefore need at least two batches, and the submitter tracks both request count and total size as it fills each one.

**Identity.** Each request's `customId` is the item's catalog number. The platform returns results in no guaranteed order, so the collector looks up the item with `customId()` and never relies on a result's place in the stream.

**Collector.** The submitter saves every batch ID. A separate Java SDK job later opens the results for each ended batch as a `StreamResponse`, from `com.anthropic.core.http`, inside try-with-resources:

```java
try (StreamResponse<MessageBatchIndividualResponse> results =
        client.messages().batches().resultsStreaming(batch.id())) {
    results.stream().forEach(response -> {
        String id = response.customId();
        response.result().expired().ifPresent(expired -> System.out.println(id + ": expired - resubmit"));
    });
}
```

The fragment shows only the `expired()` branch. The full collector also attaches `ifPresent` handlers to `succeeded()`, `errored()` and `canceled()`, the other three outcomes of `result()`. Expired items go into a queue and are submitted again in a later batch.

**Retention.** Results can be fetched for 29 days, counted from the creation of the batch. The collector copies the text into the catalog database well before that window closes, and a failed collector run can be repeated within it.